**Slower writing and a cold start on the same request**

An agent on the Claude API sends a long cached prompt at the faster paid speed, receives a 429, and resends at standard speed. The developer expects only slower output. There may be a second penalty: where the two speeds keep separate cached prefixes, the resent request finds nothing cached, and its uncached input adds to the time to first token. This is a risk of fast mode (the `speed` request field). Its documentation is the place to confirm rate limiting and cache sharing before writing the fallback logic.